Announcing a price increase or a deprecation calls for an honest, respectful, solution-oriented tone. Comparing a product with its competitors calls for confidence tempered by fairness, a basis in facts and no disparagement. Content for onboarding takes a tone that welcomes, encourages and stays clear. Each of these is a recommendation in the tone-by-situation guide of the brand-review skill (`/brand-review`), found in Anthropic's Marketing plugin.